**Claude Opus 4.5 and Claude Opus 4.6: where their vision gains apply**

Claude Opus 4.5 and Claude Opus 4.6 see better than previous Claude models. The improvement shows up in three kinds of work:

- **Images:** stronger image processing and data extraction, particularly when the context holds multiple images.
- **Computer use:** more reliable interpretation of screenshots and UI elements.
- **Video:** analysis is possible once you break the video up into frames.